**Getting a token that can list federation issuers**

Before listing an organization's federation issuers through the Claude API, you need an OAuth access token scoped to `org:admin`, since Admin API keys are refused for this call. Such a token has two possible origins. It can come from a workload identity federation rule, or it can come from logging in with the scope named on the command line: `ant auth login --scope org:admin`. With the token in hand, call List Federation Issuers at `GET /v1/organizations/federation_issuers`.